An office coordinator spends her mornings condensing long email threads and her afternoons drafting memos and updating customer records in connected apps. Her company just turned on automatic model selection, and she's curious which Claude model each kind of job will get.

At its December 14, 2026 launch, Auto, the model router in Claude Enterprise, sorted work by the type of task in the first message. Short, simple tasks went to Claude Haiku 5.5: summarizing an email thread, extracting data, or fixing grammar. Everyday work went to Claude Sonnet 5.5: drafting documents, updating records across connected apps, and completing finance and accounting tasks. So her thread summaries fit Haiku 5.5, while her memos and record updates fit Sonnet 5.5. Anthropic noted that this matching may change over time, including as new models become available.